When responses from Claude take longer than an application can accept, the model in use is one thing to reconsider. Speed and output quality are balanced differently depending on which model handles the request, because Claude models vary in capability and performance. July 2024 guidance on lowering latency therefore included choosing the Claude model that fits the particular use case.